**How many different reasons can Anthropic give on an Access Transparency event? I want a dashboard filter that lists all of them.**

Four. Access Transparency events on the Compliance API Activity Feed, which record human views and content preservation by Anthropic, carry a `reason_code` drawn from a closed set:

- `safety_review`
- `incident_response`
- `policy_violation_investigation`
- `csae_report`

Your filter can list exactly those values. The first two describe content that was viewed, and the last two describe content that was preserved. Closed doesn't mean frozen forever: if Anthropic introduces a new code, it will update its Access Transparency documentation.